**Q: Our company is writing an MCP extension, and I'm worried that someone else will pick the same identifier. How are we supposed to choose the part before the slash?**

Use a domain name that you own or control, reversed. In the Model Context Protocol (MCP), an extension identifier has the form `{vendor-prefix}/{extension-name}`, and SEP-2133 (created 2025-01-21) says the vendor prefix SHOULD be a reversed domain name belonging to the extension author. The purpose is exactly your concern: preventing identifier collisions. The convention resembles Java package naming. A company that owns `example.com` would use `com.example/` as its prefix, giving identifiers such as `com.example/websocket-transport`. Having a prefix is mandatory, while the reversed-domain form is a SHOULD. The current MCP specification takes precedence over SEP-2133, which is preserved as a historical record.